A release workflow in Sam's deployment assistant contains a subfolder with its own rollback instructions. The user approved the release workflow, the model read the rollback file for reference, and Sam's code then applied the settings in that file's header.

Under the MCP Skills extension (`io.modelcontextprotocol/skills`), which serves skills from MCP servers, the rollback folder is a nested skill with its own `SKILL.md` and YAML frontmatter. Sam's assistant is the host, and hosts MUST obtain fresh user consent before activating a nested skill. Reading the nested `SKILL.md` as supporting content activates neither the skill nor its frontmatter.

Sam should treat that read like any other supporting file and leave its frontmatter unapplied. If the rollback skill is to be activated, the host asks the user for new consent first; approval of the release skill does not cover it.